**A discovery run with no brand guide, phase by phase**

This sequence follows the discover-brand skill of Brand Voice, a Tribe AI plugin for Claude Cowork, at a company where no official brand documentation turns up.

**Phase 1, broad discovery.** Brand material is collected from the company's platforms.

**Phase 2, triage.** Material falls into five categories: AUTHORITATIVE, OPERATIONAL, CONVERSATIONAL, CONTEXTUAL and STALE. If triage produces zero AUTHORITATIVE sources, adaptive scoring applies, because conversational and operational material is now the primary brand evidence. The trust weights that multiply each score change: OPERATIONAL goes from 0.8 to 0.9, CONVERSATIONAL from 0.6 to 0.85, CONTEXTUAL from 0.3 to 0.4 and STALE from 0.1 to 0.2. AUTHORITATIVE stays at 1.0.

The effect shows in a made-up example from the skill's ranking reference. A sales-call transcript scores 0.345 by default. With the 0.85 trust weight, and with its explicitness score raised from 0.2 to 0.5, it reaches a stated 0.552.

Triage drops three kinds of result: anything with a ranked score below 0.1, duplicates of content already captured from another platform, and clearly irrelevant hits, such as a product name that contains "brand".

**Phase 3, deep fetch.** The top 5-15 sources are fully retrieved and analyzed. A ranked score above 0.5 qualifies, so the transcript at 0.552 gets in and can contribute meaningfully to guideline generation. At least one source per category is included if available, which overrides the score threshold, and so is at least one per platform if available. The rule that admits all AUTHORITATIVE sources regardless of score has nothing to act on in this run.

**In the discovery report.** The skill tells Claude to flag the change: "No formal brand guidelines found — scoring adapted to weight conversational and operational sources higher".